A developer who generates product safety summaries for an online hardware store has noticed that, when a backup model handles a refused request, its answers run longer than the page needs. She trims the text afterward in her own code, but the tokens have already been paid for.

Server-side fallback, the beta Claude API feature (header `server-side-fallback-2026-07-01`) that retries refused requests on another model, lets her cap the attempt itself. An entry in the request's `fallbacks` list can carry `max_tokens` or `output_config.effort`, and either one limits what that fallback model writes. To cap length, she puts a field like this on the backup model's entry, with a value she chose:

```json
"max_tokens": 400
```

An attempt that answers the request is billed at its model's prices, so limiting the fallback model's output limits the cost of that attempt.